**Seeing what kind of subagent made a request**

A gateway never receives the name a user gave a Claude Code agent; a user-defined agent shows up simply as `custom`. Forks appear as `fork`, agent team members running in the lead's process as `teammate`, and built-in agents under type names like `Plan`, `Explore`, or `general-purpose`. The type is attached to a subagent's own turns only, so its side requests and compaction requests have an agent ID but no type. With hint headers active (v2.1.273 onward, opt-in through `CLAUDE_CODE_GATEWAY_HINT_HEADERS=1` off the direct Anthropic API), read it from `x-claude-code-agent-type`.